Server-side storage after the response is not involved when a developer adds a system instruction partway through a Claude Messages API conversation. The instruction is only another entry in the request's `messages` array, with `role` set to `"system"`, and it travels the standard inference path. For retention purposes, these mid-conversation system messages are classed as eligible for zero data retention (ZDR), subject to the restrictions that apply to Covered Models.